Fixing `schema_compilation_rate_limit_exceeded` on Claude Opus 5.6 or Claude Sonnet 5.6 takes one of two steps: retry later, or reduce the number of different JSON output schemas being sent. The error means that the organization's share of schema compilation time is spent. Reducing schemas may not be enough everywhere. On Amazon Bedrock and Vertex AI, where the condition arrives as a 529, and with HIPAA readiness or a customer-managed encryption key, the error is more likely even with one schema. In those setups, send requests more slowly.